An application that always needed a tool call may have forced it while running on Claude Mythos 5 or Claude Opus 5. After a switch from `claude-mythos-5` to `claude-mythos-5-2`, or from `claude-opus-5` to `claude-fable-5-2`, that same Messages API request fails with a 400 error, because the newer models refuse a `tool_choice` of `any` or `tool`. To get the call, tell the model explicitly to use the tool, mark the tool `strict: true`, and set `tool_choice` to `auto`. JSON outputs are the alternative route. Neither strict tools nor JSON outputs work on Claude Fable 5.2 or Claude Mythos 5.2 when the organization uses customer-managed encryption keys.